Looking up what a script sent to the Claude API with an API key, or what came back, is not something Anthropic's Compliance API supports. The same is true of prompt text and model responses from Claude Console. Only one kind of item from this traffic can be returned, a flagged message, and it comes through the Safety Cases API.